**Q: I deleted my deny rule for Edit mid-session, but Claude Code still prompts on critical-path deletes even with `CLAUDE_CODE_EVEN_MORE_DANGEROUSLY_SKIP_PERMISSIONS=1`. Shouldn't removing it be enough?**

Removing it in the middle of a session isn't enough. A deny or ask rule that targets Bash, Edit or Read keeps the critical-path removal prompt on if it existed at launch or if Claude Code read it during the session, even when you delete it afterward. Remove the rule and restart `claude`.

If the rule was there to leave a tool out, use `--tools` in place of a deny rule. The variable applies in `bypassPermissions` mode on Claude Code v2.1.311 or later and lets commands like `rm -rf ~` run unasked, so confine it to an isolated environment you can afford to lose.